After a seasonal project wrapped up, a landscaping company finds itself paying for more places on its Claude Team plan than it has staff. Dana, the Primary Owner, wants the count brought down.

An Owner or Primary Owner can reduce the plan's total seat allocation. Dana opens Organization settings > Organization and access and, if needed, removes or reassigns members to free the seats she wants to eliminate. She clicks "Manage" under Total seats, then "Add or change seats" in the Seat breakdown modal, and clicks the "-" next to the seat type to reduce. After "Next" to review the changes, she checks the confirmation box and clicks "Confirm & purchase."

The smaller seat count takes effect at the next renewal, which for annual plans is the annual renewal date. Submitting the change brings no prorated refund.